A draft from Claude Cowork is easier to use when it follows your format and shows which parts need checking. To learn where review should begin, include the words "flag anything you're not confident about" in the request. To get your own structure and voice, place a document you like, such as a past negotiation brief, in the working folder as an example for Cowork to match.